**Checking changes for correctness bugs in Claude Code**

Before shipping a change, you can have Claude Code examine it for correctness bugs. The target may be the current diff, a pull request given by number, a branch, or a path. The skill to run is `/code-review`, or `/review` for short. A level can follow the name: `low`, `medium`, `high`, `xhigh`, and `max` are accepted, along with `ultra`. When you want the deep review that runs in the cloud, type `/code-review ultra`.